**When skills are off in Claude**

Skills let Claude store a process as written steps, such as the steps behind a launch design, and apply it again later. The feature may be turned off for you. In that case you can't save the launch design process as a skill, so use the fallback: keep the first message you sent to produce the design, and reuse that message when the next launch needs one.